**Q: I want Claude to use tools from a remote MCP server. Do I have to write my own MCP client first?**

No. The MCP connector, a beta feature of Claude Platform, connects to remote Model Context Protocol (MCP) servers directly from the Messages API. You describe the server in your request through the `mcp_servers` array, add a matching `mcp_toolset` entry to `tools`, and Claude gets access to the server's tools through that same API call. There is no separate MCP client for you to implement. The word "remote" matters here: the server has to be publicly exposed through HTTP, so a local STDIO server cannot be connected directly with the MCP connector.